Giving a Claude Agent SDK subagent a permission mode of its own works when the main session runs in `default` or `dontAsk`. There are limits on which values get used: a requested `"auto"` counts only where auto mode is available to the subagent, and a requested `"bypassPermissions"` is never applied (this exception needs Claude Code v2.1.267 or later). Within those limits, the subagent runs in whatever its `AgentDefinition` sets as `permissionMode`.